Priya has just taken over a marketing team at a logistics software company. Her predecessor's routines no longer fit the size of the group, and she has been asked to redesign how the team operates. She wants help built for someone in her seat.

Kowalah, a plugin listed in the Claude marketplace on claude.com, names her situation directly. Its listing opens: "For marketing team leaders rebuilding how their team works." The intended user is the person who leads a marketing team and is changing its ways of working. According to the listing, that leader can start from a reference process for their function and can have a plan, brief or reply drafted for a current project. Priya would find the plugin at claude.com/marketplace/plugins/kowalah, where the page offers an "Add to Claude" link.